A logistics company on Claude Enterprise has several linked organizations, and a developer there is building a dashboard that pulls audit records from all of them. She assumes she must ask an admin in each organization to flip a switch before her integration works.

The feature she needs is the Compliance API, and on Claude Enterprise it takes only one person to enable it. The primary owner turns it on, and that single action covers every linked organization at once. No organization-by-organization rollout is needed.

The role differs if the company uses Centralized Management: in that case a parent organization owner enables the Compliance API. Her first step is therefore to find out which arrangement applies, then send the request to the primary owner or, under Centralized Management, to a parent organization owner.